# The nickname was allowed, and the connection still fails

Marcus always types `ssh build` to reach his server, so his administrator added `build` to the list of permitted machines. Claude Desktop still won't connect.

This concerns SSH remote sessions in Claude Desktop on third-party (3P), version 1.40609.0 or later, where `sshHostAllowlist` names the hosts that the Claude Code engine may run on. Claude Desktop matches entries against the `HostName` that the device's `~/.ssh/config` gives for the entered host. It compares the entered host itself only when the configuration has no entry for it or can't be evaluated. Marcus's alias resolves to `build01.corp.example.com`, so the administrator enters that hostname:

```json
{
  "sshHostAllowlist": ["build01.corp.example.com"]
}
```

If Marcus's session passes through a jump host on the way to the server, that jump host must match an entry too.